**The gap in which new MCP tunnel pods can't start**

During a domain or ID correction on a Helm-installed Claude Enterprise MCP tunnel with a setup-issued server certificate, new pods are unable to start between the removal of the stored domain and a passing setup run. Have the setup command ready in advance so that it follows the removal at once. The removal sets the `tunnel-domain` key of the install's Secret to null, shown here for the install name `mcp-tunnel`: `kubectl -n mcp-tunnel patch secret mcp-tunnel -p '{"data":{"tunnel-domain":null}}'`. For research preview tunnels, the minimum release is 3.0.0.